Budgeting for a migration from Amazon Bedrock to Claude Platform on AWS should not count on existing special pricing carrying over by itself. The person to contact about commercial terms on the new platform is the Anthropic account representative. That conversation is necessary because there is no automatic transfer of negotiated discounts or AWS Marketplace private offers between the two offerings.